A computer science student building a class project on Node.js wants a single reusable function that answers yes or no: does this incoming Zoom notice carry the right signature?

The partner-built Zoom plugin, found in Anthropic's knowledge-work-plugins repository, shows such a function in its authentication guide. It loads the `crypto` module and defines `verifyWebhook(req, secret)`, which takes the request and the webhook secret. Inside, `crypto.createHmac('sha256', secret).update(message).digest('hex')` computes a keyed SHA-256 hash as hex text, and the function returns whether the computed value matches the signature header.

```javascript
const crypto = require('crypto');

function verifyWebhook(req, secret) {
  const message = `v0:${req.headers['x-zm-request-timestamp']}:${JSON.stringify(req.body)}`;
  const signature = crypto
    .createHmac('sha256', secret)
    .update(message)
    .digest('hex');
  
  const expected = `v0=${signature}`;
  return req.headers['x-zm-signature'] === expected;
}
```

Because it returns a boolean, the student can call it in an `if` at the top of any route that receives Zoom webhooks.